**Idle events can repeat a call under async tools**

Idle events in a Claude Managed Agents session with async tools can list the same tool call more than once, including a call that the client has already started. To run each call once, the client keeps a record: it stores the call's event ID before starting the tool, and stores the result before sending it. That record belongs in storage that outlives the client.